A podcast hosting service already has an Amazon S3 bucket connected to a Claude workspace and now wants Transcripts and Safety Cases delivered there too. The save is refused repeatedly, and an engineer proposes rerunning the setup file to bring the bucket up to date. Its IAM roles include `anthropic-efs-ingest`.

In Enterprise Frontier Safeguards (EFS, in beta) customer-owned storage, that is a fixed role name, and a bucket with fixed role names can't receive Transcripts and Safety Cases. More attempts won't change the result, and the setup file shouldn't be used to update this bucket.

The team changes to a new bucket instead, and selects it under both **Sealed Safety Data storage** and **Safety Case and Transcript storage** before saving. If the service were on Claude Platform on AWS, it would ask its Anthropic account team before doing anything else.